A weather-data startup has an agent prompt that says to look in `/workspace/src`, but its GitHub project is named `forecast-tools` and the agent finds nothing in that folder. The developer has been adding a step that moves files around.

The clone location is configurable in Claude Managed Agents (beta). A `github_repository` session resource, which clones a repository into the session container, accepts an optional `mount_path` field: the path where the repository will be cloned. When the field is omitted, the default is `/workspace/<repo-name>`, which here means `/workspace/forecast-tools`.

He can either point the prompt at the default path or set the field. In TypeScript, the entry in the `resources` array of `client.beta.sessions.create()` becomes:

```ts
{
  type: 'github_repository',
  url: 'https://github.com/owner/forecast-tools',
  authorization_token: process.env.GITHUB_TOKEN,
  mount_path: '/workspace/src',
}
```

With that set, the file-moving step is unnecessary.